`allowAppleEvents` is a macOS option of Anthropic Sandbox Runtime (srt) that re-enables sending Apple Events and Launch Services open requests, which `open`, `osascript` and URL-opening helpers require. It adds two sandbox rules:

```
(allow appleevent-send)
(allow lsopen)
```

It also permits mach-lookups for `com.apple.coreservices.appleevents`, `com.apple.CoreServices.coreservicesd` and `com.apple.coreservices.quarantine-resolver`. Applications launched this way run outside the sandbox, so the option removes code-execution isolation.